**The smallest version that runs**

Jonas, a student, wants Claude to call one function and answer, with no database or interface. A minimal agent loop in the Anthropic Python SDK does it: one client, one `while True:` and three branches on the stop reason.

```python
import anthropic

client = anthropic.Anthropic()

tools = [{
    "name": "get_weather",
    "description": "Get the current weather for a city.",
    "input_schema": {
        "type": "object",
        "properties": {"city": {"type": "string",
                                "description": "The city to get weather for"}},
        "required": ["city"],
    },
}]

def run_tool(name, tool_input):
    if name == "get_weather":
        return f"Weather in {tool_input['city']}: 95F, sunny"
    raise ValueError(f"Unknown tool: {name}")

messages = [{"role": "user", "content": "What should I wear in Austin today?"}]

while True:
    response = client.messages.create(
        model="claude-sonnet-5",
        max_tokens=1024,
        tools=tools,
        messages=messages,
    )
    if response.stop_reason == "end_turn":
        for block in response.content:
            if block.type == "text":
                print(block.text)
        break
    elif response.stop_reason == "tool_use":
        tool_results = []
        for block in response.content:
            if block.type == "tool_use":
                tool_results.append({
                    "type": "tool_result",
                    "tool_use_id": block.id,
                    "content": run_tool(block.name, block.input),
                })
        messages.append({"role": "assistant", "content": response.content})
        messages.append({"role": "user", "content": tool_results})
    else:
        print(f"Stopped early: {response.stop_reason}")
        break
```

`end_turn` prints the text and breaks. `tool_use` runs the tools and appends Claude's reply and the results. Anything else, such as `max_tokens` or `refusal`, prints the reason and breaks, which prevents paying for the same request repeatedly.